**Polling file metadata often: cost and ceiling**

A dashboard that refreshes file lists and metadata all day adds nothing to a Claude API bill, since those calls, like uploads, downloads and deletions, carry no price. What constrains such a dashboard is request volume. Roughly 500 file-related calls per minute is the Files API rate limit, and sales@anthropic.com is the contact for raising it.